**I finished a contract review in Claude Cowork, but the sales director who asked for it won't read anything that sounds like a legal memo. Can Claude rewrite it for her?**

The Commercial Legal plugin has a skill for this job: `/stakeholder-summary`. It translates a contract review into a summary that the business stakeholder will actually read. It pairs naturally with the same plugin's `/review` skill, which checks a vendor agreement, NDA or SaaS subscription against your playbook: `/review` produces the legal review, and `/stakeholder-summary` turns that review into something written for a business reader like your sales director. You need the Commercial Legal plugin added to use the skill, and it may not be available yet if your admin manages plugins.